A junior faculty member has decided to redirect her project and must explain the change to her mentoring committee in a brief document.

The Problem Inversion Strategies reference, in the scientific-problem-selection skill of Anthropic's Bio-Research plugin, defines an output for this: a three-page Problem Inversion Analysis. Page 1 covers the current situation, with the obstacle, the root cause of being stuck, the original plan and current capability. Page 2 applies the three strategies: unfixing parameters, substituting comparable goals, and working from answer to question. Page 3 gives the recommended path, with the selected strategy, the new direction, why it is better, the communication approach and a new timeline.

When she explains why the new path is better, the template asks her to argue not just "it works" but "it's more interesting."